**Q: My MCP webhook received a "terminated" message. I figure that's just a pause, and the subscription is still sitting on the server waiting for me?**

It is not a pause. In the MCP Events extension (SEP-3415, 2026-10-05), this control envelope means that the subscription has ended and no longer exists on the server:

```
{"type":"terminated","error":{"code":...,"message":...,"data":...}}
```

One example cause is that authorization was revoked. The `error` object has `code`, `message` and `data` fields.

You may be thinking of suspension, which is different: a server may suspend delivery after repeated failures (`deliveryStatus.active: false`), and a later successful refresh reactivates that subscription. A webhook endpoint that receives `terminated` MUST forward it to the consuming client through the channel it uses for events.